Thinking on Claude Mythos 5.1 is listed as adaptive and always on. Adaptive thinking lets the model decide how much to think, and the effort parameter steers that decision. On the Claude API, effort defaults to `high` for this model. By comparison, Claude Opus 5.6 and Claude Sonnet 5.6 also have always-on adaptive thinking but default to `medium`. Claude Mythos 5.1 (`claude-mythos-5-1`) requires verification through an Anthropic verification program.